**Redacting a secret from a bash command in Claude Code**

A bash command containing a secret doesn't have to be refused outright. A hook on PreToolUse, the Claude Code event that fires ahead of a tool call, can strip the secret and let the command run. It returns the rewritten input with a `permissionDecision` of `ask`, which shows the user the new call for approval, or `allow`, which skips the prompt:

```json
{"hookSpecificOutput": {"hookEventName": "PreToolUse", "permissionDecision": "ask", "updatedInput": {"command": "..."}}}
```

The field carrying the rewrite is `updatedInput`. Because it stands in for the entire input object, unchanged fields that the hook omits will disappear.